Asset Roll Forward (`ASSET_ROLL_FORWARD`) is a TRES Finance report of asset quantity movement, and it works at summary level only. Individual transaction dates do not appear in it. Because of that limit, the tres-report-advisor skill in the TRES Finance plugin for Claude Code tells Claude to recommend two exports when a user needs summary movement together with transaction detail: Asset Roll Forward and the Transaction Ledger (`BASIC_RAW_TRANSACTIONS`).